**Q: Before I add the Sybill plugin, I'd like to know what it exposes to Claude. How many tools are there, and what are they called?**

The Sybill plugin, which lets users ask Claude about their sales calls, deals and pipeline, provides five tools. Sybill's page in the Claude marketplace lists them under these exact names:

```
ask_sybill
list_conversations
get_conversation
list_deals
get_deal
```

The names fall into three groups. Two refer to conversations, `list_conversations` and `get_conversation`. Two more follow the same list-and-get naming for deals, `list_deals` and `get_deal`. The remaining tool, `ask_sybill`, is the only one named after the product itself, and it appears first in the list.